**Q: I opened our OAuth app's settings in the Claude Console to set up signing in with Claude, and our connector isn't listed. My colleague handles the directory listing. What's wrong?**

The split between you and your colleague is the likely cause. Signing in with Claude (beta) needs one Claude account that manages both the OAuth app and the connector listing. Your connector appears in the app's settings only for someone who is an Admin of the Claude Console organization and who also manages the listing on claude.ai. Being a Console Admin without managing the listing isn't enough, and neither is the reverse.

Pick one Claude account that holds both roles and do the setup from it. If you are on a Team or Enterprise plan, use an account that is an Owner or Primary Owner.